**`error.message` saying "revoked" after a 401**

`error.message` on a 401 `authentication_error` can describe a customer's access token as "revoked." In Claude Platform linked billing (beta), that word has an ordinary explanation: refreshing the customer's OAuth tokens revokes the access token issued before. The connection, which is the record tying the customer's Claude organization to one of your user profiles, may therefore still be in place. Try the newest access token before concluding that it ended.